Dozens of repositories run on Oskar's shared hosts, each granting its own permissions and shipping its own hooks. He wants cloud sessions to follow one central configuration instead.

The Claude Code self-hosted runner (public beta, Team and Enterprise plans) controls this with `--trust-workspace`, or `SELF_HOSTED_RUNNER_TRUST_WORKSPACE`. It is on by default and honors a repository's `permissions.allow` and `additionalDirectories`. Turning it off ignores both:

```bash
--trust-workspace false
```

On v2.1.319 or later, `false` also ignores the repository's hooks. On v2.1.339 or later, it ignores the repository's `model` and its access-granting `sandbox.*` keys, such as `sandbox.network.allowedDomains`. Settings that sessions still need go in the host config directory's `settings.json`.

Oskar launches sessions through a wrapper script set with `--exec-path`. That script, like a runner `command` hook, must pass on `CLAUDE_CODE_IGNORE_PERSISTED_TRUST`, or it can undo `false`.